**Q: My Claude Opus 5 debugging agent buries the conclusion under a play-by-play. Is there prompt text that trims the commentary and puts the result first?**

This instruction tunes Claude Opus 5's narration down by setting the cadence and shape of its updates:

```text
Before your first tool call, say in one sentence what you're about to do. While working, give a brief update only when you find something important or change direction. When you finish, lead with the outcome: your first sentence should answer "what happened" or "what did you find," with supporting detail after it for readers who want it.
```

It asks for a one-sentence plan, sparse updates mid-task, and a final message that opens with the finding.